Fixing the setup of an MCP tunnel in Claude Enterprise can mean repeating it. The setup component is not limited to a single run, and a second run is one of the available repairs. Behind a forward proxy that intercepts TLS, the proxy must pass the `anthropic-beta` header unchanged in that component's requests to `api.anthropic.com`. Anthropic files the rerun, together with revoking an unused CA (certificate authority), under "Setup repairs."